Three things are waiting on Daniel's desk at his translation agency, a GmbH: a finished job that needs billing, a client who is owed a credit, and a customer who has not paid for weeks.

All three fall under invoicing in the Legistry connector for Claude, listed in the Claude marketplace for German GmbH and UG companies. According to the listing, Claude can issue invoices (Rechnungen) and credit notes (Gutschriften), view open invoices, and create dunning notices (Mahnungen), the reminders for unpaid bills. The tool list includes `create_rechnung` for invoices and `create_mahnung` for dunning notices.

Daniel can begin by asking which invoices are open, a read-only request that Claude carries out without asking back. He can then have it issue the invoice and the credit note and create the dunning notice. The listing says Claude asks for permission before every change.